**`Read` rules, hooks and the sandbox don't filter terminal text**

`Read` permission rules, hooks on the `Read` tool, and the sandbox leave terminal text unfiltered when Claude looks it up in the Claude Code VS Code extension (version 2.1.339 or later). A hidden file's contents can therefore reach Claude through terminal output. If those mechanisms are how you hide files, add an `ask` rule for the terminal tool so that Claude requests approval first, for example in `~/.claude/settings.json`:

```json
{
  "permissions": {
    "ask": ["mcp__claude-vscode__getTerminalCommands"]
  }
}
```